**How do I work out how long and how detailed Claude's support replies should be?**

Try scripting the real dialogue. When you outline the ideal chat for your Claude support bot, Anthropic's customer support agent guide suggests you might write the actual words of the exchange. Seeing full sentences on the page gives you a sense of the ideal tone, response length and level of detail you want from Claude.

A second optional aid helps with structure. Some customers find it useful to draw an interaction flowchart of the possible conversation inflection points, the places where the chat can head in different directions depending on what the user requests. That flowchart supports the step of breaking the interaction into separate tasks.